Zero data retention and HIPAA readiness are two data handling categories on Claude Platform, and a developer may want to know whether Claude's reasoning mode qualifies for them. On the `/v1/messages` endpoint, both list it as eligible, though for zero data retention, restrictions apply to Covered Models. The mode in question is adaptive thinking, offered on select models, where Claude chooses for each request whether and how much to think.